Code that calls Claude through Google Vertex AI can run on Cloudflare Workers or Vercel Edge Runtime, and on several runtimes with version minimums. Node.js must be 18 LTS or newer and a non-EOL release, meaning one that has not reached end of life. Deno starts at v1.28.0, Bun at 1.0 and Nitro at v2.6. Jest needs version 28 or greater with its `"node"` environment, and TypeScript support begins at 4.5. These are the requirements of Anthropic's `@anthropic-ai/vertex-sdk` package.